A logistics startup has a freight-quote assistant that must open carrier websites, fill in shipment forms and read back prices. The team calls Claude through Amazon Bedrock (bedrock-runtime) and wants to know which models can do this there.

The browser use tool fits: Claude navigates, reads and acts on webpages in a browser that the application runs. On Amazon Bedrock (bedrock-runtime) it is available through the Messages API for these models:

- Claude Fable 5.2, Fable 5.1 and Fable 5
- Claude Mythos 5.2 and Mythos 5.1
- Claude Opus 5.6, Opus 5.5, Opus 5 and Opus 4.8
- Claude Sonnet 5.6, Sonnet 5.5 and Sonnet 5
- Claude Haiku 5.5

The team picks one of these 13 and adds a single entry, with no `name`, to the request's `tools` array:

```json
{"type": "browser_toolset_20260801"}
```